**One Slack thread equals one Claude Tag session, right?**

*I found a session for the thread and deleted it. Done?*

Not necessarily. A single thread can have several Claude Tag sessions, which happens, for instance, after someone sends `@Claude !restart`. On the Enterprise plan with the Compliance API enabled, go through the list of remote sessions and collect the `id` of every session whose `slack` field shows the thread's `channel_id` and `thread_id`. Include archived sessions in that search. Then send the delete request (the endpoint is in beta) once for each `id`. Also watch for a session with a `thread_id` of `null`: it belongs to the whole channel or direct message and can hold the thread's messages too.